An analyst wants to chart how much time and how many tokens each stage of a language port used, and she needs to know the record's format before writing her parser.

The feasibility prompt in Anthropic's Claude Code Migration Kit (`prompts/00-feasibility.md`) appends one timestamped line for its step to `migration/cost-log.tsv`. If the file is absent, Claude creates it with this tab-separated header:

```
step\ttimestamp\twall_clock_min\ttokens\tsubagents\tmodel
```

Rows are plain tab-separated values with no `key=` prefixes. They hold real values where available and `unknown` where not, so her parser should accept that word. The prompt's example of a valid row is:

```
3	2026-06-11T14:02Z	21	2035336	35	claude-sonnet-4-6
```

The step number and values vary from run to run, but the format doesn't.